An analyst reports that Claude couldn't reach the energy-usage MCP server ten minutes ago. The developer needs the logs that cover that moment.

For an MCP tunnel in Claude Enterprise, read the last 15 minutes from both the tunnel client and the proxy, since the failure can lie in the client's connection or at the proxy. On Helm, with the name `mcp-tunnel`:

```bash
kubectl -n mcp-tunnel logs -l app.kubernetes.io/component=gateway -c tunnel-client --prefix --tail=-1 --since=15m
kubectl -n mcp-tunnel logs -l app.kubernetes.io/component=gateway -c mcp-proxy --prefix --tail=-1 --since=15m
```

On Docker Compose, from the deployment directory:

```bash
docker compose logs --since 15m tunnel-client
docker compose logs --since 15m mcp-proxy
```

Then check the connection, the TLS handshake and the routing, in that order. A research preview tunnel in claude.ai needs release 3.0.0 or later.